Anyone looking for the instructions that tell Claude how to review a pull request in anthropics/claude-plugins-official, Anthropic's plugin repository on GitHub, will find them at `plugins/code-review/commands/code-review.md`. The settings at the top of that file carry the description "Code review a pull request" and the line `disable-model-invocation: false`. The command defined there is `/code-review`, which belongs to the code-review plugin.